**Deciding whether a Claude Code hook should trust an MCP tool**

When a `PreToolUse` hook has to judge an MCP tool call, two identifiers are close at hand: the server's name and the `mcp__<server>__` prefix on the tool name. Trust decisions should not rest on either one. Check the origin of the server's definition instead, which Claude Code reports in the `source` key of the `mcp_server` input object (v2.1.274 or later). If your hook meets an unfamiliar origin value, the Agent SDK reference entry that enumerates them all and covers unrecognized ones is `McpServerProvenance`.